Danielle, a freelance consultant, is due to advise a client on simplifying their agents. She would like to see one full consolidation happen on a small practice system before she touches the client's code.

Anthropic's single agent loop kit ships such a system in `examples/support-desk`. It is a small, runnable support agent with a router and six subagents, built so that each subagent has a known right answer. The folder holds both versions: `app/` is the system before the change and `single_loop/` is the system after it.

To try it, Danielle follows `examples/support-desk/RUNBOOK.md`. The runbook lets her watch Claude Code audit the support agent, fold one subagent (turn it into a skill and tools in the main agent), and print the before and after numbers. The kit's README presents this as a ten-minute trial.